Priya builds a tenant-help assistant and fills her prompt's blanks with made-up text, but her samples never resemble what the live system would send. The Claude Cookbook recipe "Generate synthetic test data for your prompt template" (published August 16, 2024) addresses this. It is a Python notebook using the Claude API with `MODEL_NAME = "claude-sonnet-5-5"`. A variable is a double-braced placeholder such as `{{thing1}}`. Before generating values, Claude writes a `<planning>` block that reasons, for each variable, about who would supply it in production and what a realistic value looks like. The notebook extracts that plan from `result`, Claude's generated text, so Priya can read it:

```python
import re
planning_match = re.search(r"<planning>(.*?)</planning>", result, re.DOTALL)
```